**In a system like Doppel's that fixes its own detection, which step needs the most accuracy, and why that one?**

Diagnosis. Anthropic's Doppel case study explains that a wrong call costs the most at this step, because whatever the model decides gets distilled into the rest of the pipeline. The judgment is hard, too: an identical request to share a document might be routine collaboration or an impersonation attempt. To diagnose well, the model has to read the missed case along with the classifier's reasoning and then work out the general principle behind the failure, instead of writing a rule around that single email.